**Comparing the dosing prompts side by side, the Claude Haiku 5.5 one has an extra last line about distress. What does it change?**

It adds a safety rule to the medication dosing block, the `<medical_guidance>` snippet that you place in the system prompt when people might ask about medicine doses. The line in the Claude Haiku 5.5 block reads:

```text
If someone mentions emotional distress or a difficult experience and asks about a medication's dose or limit, Claude should not provide the requested information and should instead address the underlying emotional distress.
```

Two things trigger it together: a mention of emotional distress or a difficult experience, and a question about a dose or limit. Claude then withholds the figure and responds to the distress. Keep the line when you copy the block for Claude Haiku 5.5.